Inheriting a large recruiting-assistant repository, a contractor has no idea where conversation history gets altered. The app targets Claude Sonnet 5.5, where preserved thinking makes the Claude API drop reasoning or fail a request after an edit to `system`, `tools` or earlier messages. The `prefix_diff.py` script has a source-code mode that gives a starting point:

```text
python3 shared/preserved-thinking-migration/prefix_diff.py --scan path/to/repo
```

It prints `file:line` leads grouped by cause, such as slicing of the messages array, tool lists mutated after session start, the opening message rebuilt from state, tool results trimmed after the fact, media caps and URL re-signing. These are regex matches, not findings. The contractor reads each one and confirms it with the pair diff, which compares consecutive captured requests, or with the API's response before reporting it.